**Feature permissions Google may request for Claude for Google Workspace**

Beyond the two permissions Claude for Google Workspace (beta) needs, Google may ask for permissions tied to two features, even if you don't have those features. Native Google charts in Slides involves reading, changing and deleting any spreadsheet you can open, and creating new ones. Auto-open in Docs and Sheets involves creating triggers, which run code without you starting it. Treat a permission granted in one app as granted in Docs, Sheets, and Slides together.